Two landscaping companies write to the support desk of a quote-writing app on the same morning. Both see "AI unavailable", both pay for Claude from their own organizations, and the app's single error message hides that their problems differ.

Under Linked billing on Claude Platform (beta), a request refused on `/v1/messages` carries its code in `error.details.error_code`, and two codes concern the customer's account:

- `user_profile_not_billable` can mean that the customer's organization can't be billed, for example because it has no billing set up.
- `linked_organization_spend_limit_reached` has three causes: the customer's spend through the app reached their cap, their organization reached its own monthly spend limit, or no credit on their account can pay.

The app can show a different message for each code. In both cases the Claude API refuses the customer-billed request and doesn't charge the app's maker instead.